After a Terraform apply that was meant to change only the model, a bike manufacturer's support channel lost its custom instructions for Claude. The developer was used to direct Claude Tag API requests, where an omitted setting stays unchanged.

The Anthropic Terraform provider behaves differently. Its Claude Tag channel and workspace resources (beta, Claude Enterprise organizations only) require `settings`, and Terraform clears any of these five that are left out: `enabled`, `instructions`, `model`, `environment_id`, and `guest_policy`.

The channel or workspace then inherits that setting, and the stored value can't be recovered, so the team has to write the instructions again. From now on every value worth keeping among the five belongs in `settings`. The empty form clears all of them:

```hcl
settings = {}
```